Priya, a network administrator at a logistics firm, notices something odd in the proxy logs. Each time a developer asks Claude Code to read a documentation page, a call to `api.anthropic.com` shows up just before the request to the documentation site. She wants to know whether that pairing is expected.

It is. WebFetch, the Claude Code tool that retrieves web pages, runs a domain safety check ahead of each fetch. It takes the hostname from the URL, sends it to `api.anthropic.com`, and has it compared with Anthropic's domain safety blocklist. The page request comes only after that check.

Priya therefore needs the developers' machines to be able to reach `api.anthropic.com`. If her network blocks that domain, the check can't complete, WebFetch can't confirm that the site is safe, and the page isn't fetched.